**Who do I ask for a working key? The Claude Tag API answered with this:**

```text
this API takes a scoped API key that is bound at the organization level
```

Ask your organization's primary owner. That message belongs to the `403` error `organization_level_scoped_api_key_required`, and it means that what you sent isn't an Enterprise Admin API key that belongs to the organization as a whole. The primary owner can provide one, and you send it in the `x-api-key` header.

A missing header or an unrecognized key returns `401` instead, so this `403` is about the kind of key. The Claude Tag API is in beta and open to Claude Enterprise organizations only.